**Laptop and build server picked different provider releases**

*We ran `terraform init` on two machines a while apart and got different releases of the Anthropic Terraform provider. We only commit our `.tf` files. How do we stop this?*

Commit one more file: `.terraform.lock.hcl`. Running `terraform init` selects the newest release of the provider and records it there. Since your repository lacks that record, each machine made its own selection.

With the lock file committed, every machine uses the recorded release. It stays on that release until you ask for a newer one:

```bash
terraform init -upgrade
```

Commit the lock file again after upgrading, so that the other machines move to the same release.